# Questions and answers: practicing a concept in a Claude chat

**Can Claude give me something to practice on, or only explanations?**
It can build a practice tool right in the chat, with the explanation beside it as you work. Ask for something interactive and you might get a simulation whose inputs you change, a quiz that shows where you are off, or a problem that responds while you solve it.

**What produces these tools?**
They are inline visuals. When a visual is the clearer answer, Claude creates a custom one as part of its response. It streams in next to the text, and you keep talking afterward. Other examples are a diagram you click into, a chart you filter, or something that plays a sound.

**Is this an image generator?**
No. Inline visuals are diagrams, charts and tools. Many are interactive, with buttons, sliders, draggable points and even sound.

**Can the practice match my own course?**
Yes. Claude builds the visual from what you give it, drawing on the conversation so far, files you uploaded, or what it knows about you. Bring lecture notes, lab data or a difficult problem, and the quiz, correction, chart or map of ideas is built around that material.

**What should I type?**
Two prompts that fit: "I get this concept on paper. Give me something interactive so I can try it and see what changes," and "Quiz me on this concept — I want to find the gaps before the exam does."

**Where does it work?**
On claude.ai on the web and in the desktop apps, on all plans while the feature is in beta. It is not on mobile yet.